Where Claude is accessed determines which OpenTelemetry setups are open. On Claude Platform on AWS, on the Claude API, and on the Anthropic managed form of Claude Models on Google Cloud, spans can come from the API alone or from the API plus the Anthropic SDK. SDK tracing follows a separate availability list. That three-platform limit belongs to API tracing and to any setup pairing it with SDK tracing.